**Who can use the Enterprise Admin Console for Claude Desktop**

An IT manager at an architecture practice, Leila, reads that Claude Desktop can now be administered from a browser. Her practice runs the app with Microsoft Foundry as its inference provider, and she wants to know whether it qualifies and whether she can begin on her own this afternoon.

Two conditions apply to the Enterprise Admin Console, the optional web console that Anthropic announced in beta on September 8, 2026. First, it is for organizations that run Claude Desktop on third-party clouds, meaning model requests go to Amazon Bedrock, Google Cloud, or Microsoft Foundry. Leila's practice meets that one. Second, the console is available only once Anthropic sets up an organization for the deployment. Leila can't complete that step herself, so she starts by asking her Anthropic representative and then signs in at claude.ai/admin-settings.